Claude Code, Anthropic's coding product, can be reached from a browser, from the mobile app or from Claude on desktop. Anthropic lists these three routes under the heading "Access anywhere" and describes them as "Great for parallel work or on-the-go coding." Slack is another entry point, since users can kick off coding tasks there.